**Delete Service Account Workspace Member is idempotent**

Delete Service Account Workspace Member, the Claude API endpoint that removes a service account from a workspace, is idempotent: sending the same removal again leaves the same end state as sending it once.

```
DELETE /v1/organizations/workspaces/{workspace_id}/service_accounts/{service_account_id}
```

Each call needs an OAuth access token with the `org:admin` scope, and Admin API keys are not accepted.